`{"type": "compact_20260112"}` with no other fields is a complete threshold compaction edit for the Claude Messages API. Threshold compaction (beta, header `compact-2026-01-12`) replaces older context with a summary, and this minimal form accepts every default: `trigger` is `{"type": "input_tokens", "value": 150000}`, `pause_after_compaction` is `false`, and `instructions` is `null`, which means the model's default summarization prompt is used.

```python
client = anthropic.Anthropic()
messages = [{"role": "user", "content": "Help me build a website"}]
response = client.beta.messages.create(
    betas=["compact-2026-01-12"],
    model="claude-opus-5-6",
    max_tokens=16000,
    messages=messages,
    context_management={"edits": [{"type": "compact_20260112"}]},
)
```